# Code review: a health monitor for an Amazon S3 EFS storage bucket

The Python script under review monitors an Amazon S3 bucket registered as customer-owned storage for Enterprise Frontier Safeguards (EFS, beta). It calls the Admin API through the Anthropic Python SDK:

```python
import anthropic

client = anthropic.Anthropic()

storage = client.beta.organization.external_storage.retrieve(
    "estrg_01SDCCSbTxrXDpWc1phhtcfK"
)

if storage.status.healthy:
    print("bucket is working")
```

**Comment 1: the call is right.** `external_storage.retrieve` takes the storage ID and returns one bucket with its `status`.

**Comment 2: branch on `storage.status.type` first.** The fields `healthy` and `last_checked_at` accompany the types `available`, `active`, and `draining`. A bucket in `pending_configuration` is outside that list, so the script should test the type before reading them.

**Comment 3: the printed message claims too much.** `healthy` says only that the latest check passed. It and `last_checked_at` are written when the bucket is activated and when the bucket passes Anthropic's check before being attached as `safeguards_storage`. On Claude Platform, the daily check writes them as well, provided it reaches a result. A day without a result leaves both untouched, so a broken bucket can keep reporting `true`. Print `last_checked_at` beside it, and word the message as "passed latest check".

**Comment 4: add a second signal.** The way to notice a failure is to watch for new objects under `slab/` or `safeguards-data/slab/` in the bucket while requests are being sent.

**Comment 5: handle deletion.** A `draining` bucket also has `removal_started`, which becomes `true` once a delete has begun. The Claude Console then shows **Deleting**.

A revised version:

```python
status = storage.status
print(f"status: {status.type}")

if status.type in ("available", "active", "draining"):
    print(f"passed latest check: {status.healthy} ({status.last_checked_at})")

if status.type == "draining" and status.removal_started:
    print("delete has begun")
```